**Admin-panel labels that leak into a school timetable agent**

A scheduling agent for schools runs on Claude Opus 5.6 with tools marked `strict: true`, the Claude API setting that holds tool inputs to their schemas. A colleague adds display hints to the Pydantic models through `json_schema_extra` so the admin panel can sort its columns, and requests start returning 400.

Claude Opus 5.6 and Claude Sonnet 5.6 reject a schema keyword that isn't part of JSON Schema, for example a custom `x-order`. Such keywords don't have to be typed into a schema by hand. They can arrive through Pydantic's `json_schema_extra`, through Zod's `.meta()` in TypeScript, or in an MCP server's schema, and the SDKs leave them in strict tools and raw schemas.

The developer should inspect the generated schema that is actually sent, remove the non-standard keywords, and keep the display hints elsewhere in the app.